# Design note: the audio path of dictation in Claude for M365

Dictation in Claude for M365, the add-in for Excel, PowerPoint, Word, and Outlook, converts a spoken prompt into text. It runs in the desktop versions of those applications only. The route that the audio takes also accounts for the feature's limit on how the add-in may be connected.

**Transcription is remote.** As soon as dictation starts, the add-in streams audio to Anthropic's transcription service. This is the infrastructure behind dictation in the Claude apps as well. No transcription takes place on the user's device.

**Text appears live.** The transcript displays in the composer, the field where the prompt is written, in real time, so words show up while the user is still speaking.

**Speech counts as a prompt.** Claude for M365 can run with direct Claude authentication or connect through a third-party platform such as Amazon Bedrock, Google Cloud Vertex AI, Microsoft Foundry, or an LLM gateway. In the third-party case, the add-in does not send prompts straight to Anthropic. Spoken audio is in effect a prompt, and dictation depends on streaming that audio to Anthropic. For that reason the feature is not offered under third-party authentication, and only organizations with direct Claude authentication have it.

**Audio is not kept.** Once transcription is done, the audio is not retained. What remains is the transcribed text in the composer.

An administrator whose organization routes Claude for M365 through Microsoft Foundry, for example, should expect dictation to be unsupported for its users even in desktop Word or desktop Outlook.